A developer for a gardening nonprofit has written a video-call component for volunteer workshops. The site keeps its routes in a `pages/` folder, and she needs a page that shows the component without the server trying to render it.

The Pages Router example in the Zoom plugin for Claude, from Anthropic's knowledge-work-plugins repository, handles this in `pages/video.tsx`. The Zoom Video SDK uses WebAssembly and must run only in the browser, so the page loads the video component through `next/dynamic` with server-side rendering (SSR) disabled:

```tsx
// pages/video.tsx
import dynamic from 'next/dynamic';

// Dynamic import to prevent SSR issues
const VideoComponent = dynamic(() => import('../components/Video'), {
  ssr: false,
});

export default function VideoPage() {
  return <VideoComponent />;
}
```

Her call component goes at `../components/Video` relative to the page, and `{ ssr: false }` keeps it out of server rendering.